**Client-side refusal fallback: platforms and models**

Client-side refusal fallback, the Claude SDK middleware that retries refused requests from a fallback list, is in beta on every platform that offers it: the Claude API, Amazon Bedrock, Amazon Bedrock (bedrock-runtime), Claude Platform on AWS, Claude Models on Google Cloud (both Anthropic managed and Google managed), and Microsoft Foundry.

Supported models:

- `claude-fable-5-2`, `claude-fable-5-1`, `claude-fable-5`
- `claude-mythos-5-2`, `claude-mythos-5-1`, `claude-mythos-5`
- `claude-opus-5-6`, `claude-opus-5-5`, `claude-opus-5`
- `claude-sonnet-5-6`, `claude-sonnet-5-5`
- `claude-haiku-5-5`